**I'm new to connectors. I asked Claude Code to send a file from my laptop to one and got a permission prompt, even though I'm in auto mode. I thought auto mode handled approvals?**

It handles most of them, through a classifier model that reviews actions instead of you. File transfers have a special case: the first file transfer from your computer to each connector shows a permission prompt. A matching allow rule doesn't suppress it, and neither does the classifier allowing the transfer.

Three connectors are outside this case: Google Drive, Gmail, and Microsoft 365. For any other connector, expect the prompt on the first transfer, and expect it separately for each connector you send files to.